The selection record is the part of the claude-for-manufacturing supplier-bid contract that captures a purchasing choice. One is written per sourcing event, at the point when the buyer tells the `supplier-quote-request` skill which bid they chose. The contract states the division of roles directly: "The buyer decides; the skill records it." A recommendation is never a selection record.